From 43% in open beta to 92%: that is how far the share of non-technical users who successfully built a workflow within one session climbed on Agemo's automation platform. Claude's intelligence and the product's surrounding context systems were named as the drivers of the increase. The figures and that attribution come from Anthropic's customer case study on CodeWords.